Pointing `/cd` at a symlink doesn't get around a directory block in Claude Code. When the user runs `/cd` to move the session, the deny check looks at each way the target can be spelled and at every symlink hop along its resolution, so anything that leads to a denied path is refused as well. Blocking selected directories takes a `Cd(<path-pattern>)` deny rule, as below, and switching the command off completely takes a bare `Cd` deny rule.

```json
{
  "permissions": {
    "deny": ["Cd(**/node_modules)"]
  }
}
```